Shoudan and Nokori are two agents in the Nakama, the fleet that Shahboz Ibragimov of Anthropic's Japan team runs on Claude Managed Agents and described in October 2026. Shoudan ("opportunity") reads recent customer interactions and pushes updates into Salesforce, which keeps opportunity records current without manual data entry. Nokori ("what remains") runs at the end of the day: it scans his calendar, reads the attached meeting transcripts, summarizes each meeting and drafts follow-ups from the fleet's shared knowledge base.